A guarantee that uploaded data is deleted is not something that an expiry on a Claude Files API file provides. Expiry does have a defined effect: messages that reference the expired file fail. Developers planning data handling should therefore not treat the C# SDK's `ExpiresInSeconds` upload property as a deletion guarantee, and should first consult what Anthropic's Files API documentation says under File expiration.